A second-year law student enters a due date for an Illinois eviction client and notices a warning attached to the entry. He entered the date carefully and wonders what went wrong. The warning reads:

```
warnings: no-plausibility-band
```

It comes from the `/legal-clinic:deadlines` skill in the Claude for Law School Clinics plugin. The skill's plausibility check relies on typical ranges kept in `legal-clinic/references/plausibility-bands/IL.md`, and for Illinois that file ships as a placeholder. Until the clinic's supervisor fills it in, every entry that the skill accepts carries this warning and the check is effectively off. The skill's acceptance of his date therefore says nothing about whether the date is plausible. The fix belongs to the supervisor, who has to complete the Illinois ranges and citations.